**How to plan a Claude Enterprise rollout across computers, browsers, phones and developer teams**

These planning steps cover four Claude products that employees are likely to ask for.

1. **Deploy Claude Desktop to managed computers.** Claude Desktop supports enterprise deployment on Windows and macOS via MDM (mobile device management, the system that IT uses to distribute software and settings to company devices). Use its managed configuration to set the app up centrally, and prepare an extension allowlist, which is the list of extensions permitted in Claude Desktop.

2. **Review the browser extension.** Claude's extension for the browser is Claude in Chrome. It has permissions and admin controls, so decide how you want those set before announcing it to staff.

3. **Tell phone users what they get.** The Claude Mobile Apps run on both iOS and Android. Your launch message can mention voice mode, dictation, widgets and shortcuts, all of which the mobile apps offer.

4. **Bring in the developers.** Claude Code can be used with a Team or Enterprise plan, so an organization on either plan can configure and deploy it for its engineers.

5. **Measure Claude Code uptake.** After launch, open Claude Code Usage Analytics, which lets administrators track adoption and usage of Claude Code across the organization.

A company with Windows laptops in finance, Macs in design and a mix of iPhones and Android phones can cover all of those devices with steps 1 and 3.